**Claude API returning 402. We run through AWS. Where do I fix it?**

A 402 has the error type `billing_error`, and it means something is wrong with your billing or payment information. The place to check depends on how you access Claude.

If "through AWS" means Claude Platform on AWS, review your payment details in AWS Marketplace. Otherwise, payment details are checked in the Claude Console at https://platform.claude.com.

Keep this error distinct from spending limits, which use other statuses. Reaching an organization or workspace spend limit that you set returns a 400 (limits on the Claude Code workspace can return a 429), and reaching your usage tier's monthly spend cap returns a 429.